An admin portal for a chain of fitness clubs shows how the company's Claude organization is configured. The developer rebuilds each setting by replaying change events on top of defaults written down a while ago, and one displayed value turns out to be wrong.

Replaying the Compliance API Activity Feed cannot reliably produce current values. Activities such as `claude_organization_settings_updated` record a change that someone saves to a setting. When Anthropic changes a setting's default, the feed records no activity at all, so a value derived from history can drift without any event to explain it.

The call that fits is the Get effective organization settings endpoint, which gives a setting's current value. The portal can use that endpoint for its "current configuration" panel and keep the Activity Feed for a history panel listing the changes people saved.